**Q: How many small cases does the math-olympiad verifier want checked before it believes a pattern? Three?**

It sets no count, and three can be misleading. Pattern 17, "Test past the first nontrivial block", in verifier_patterns.md from the math-olympiad plugin in Anthropic's claude-plugins-official repository, asks "what makes the small cases easy?" The verifier finds the parameter value where that degeneracy disappears, and the claim must survive at least one case beyond it.

In the pattern's example, someone reports: "Checked m = 1, 2, 3: all blocks have rank 1." But m ≤ 3 gives only 1×2 blocks, so rank 1 is forced. The first 2×2 block appears at m = 4, and the claim fails there.